**`events/subscribe` applies to webhooks only**

`events/subscribe` is the method in SEP-3415, the Model Context Protocol Events extension (created 2026-10-05, Final), that sets up webhook delivery, and it is used for nothing else. The explicit step exists because the server has to learn where to POST events. The other two delivery modes, poll (`events/poll`) and push (`events/stream`), work without calling it.